**Comparison: create tools and get tools in the Affinity plugin for Claude**

The Affinity plugin, whose Claude marketplace page carries the tagline "Search, update, and prep deals without switching tabs," brings a firm's Affinity data into Claude through 24 listed tools. Their names fall into two unequal sets. Only three are create tools, while 21 begin with `get_`. Each create tool concerns a different kind of object: a list entry, a note or a reminder. Each of those objects also has get tools named after it.

| Object | Create tool | Get tools |
|---|---|---|
| Lists and list entries | `create_list_entry` | `get_lists`, `get_list_info`, `get_list_fields`, `get_list_field_dropdown_options`, `get_list_entries`, `get_single_list_entry` |
| Notes | `create_note` | `get_notes`, `get_notes_for_entity`, `get_entities_attached_to_note` |
| Reminders | `create_reminder` | `get_reminders` |

Lists have the widest coverage of the three, with six get tools beside one create tool. Those six names refer to lists as a whole, to information on a list, to list fields and their dropdown options, and to entries both in the plural and singly. Notes have three get tools, and reminders have one.

Together the rows account for 13 of the 24 tools: the three create tools and ten get tools. The other 11 all carry the `get_` prefix, and their names refer to companies, people, the current user, relationship strengths, meetings, transcript fragments and entity fields.